The Creative Value Lens lesson in Claude Academy's AI Fluency for Creative Work course teaches that mismatches between a creator's priorities and an audience's priorities are worth naming. The lens describes creative value in three dimensions, Expression, Connection and Distinctiveness, and one goal of the lesson is that learners can surface the places where what they value differs from what their audience or market values.